The Managed Agents API is the Claude Platform API through which outcomes are used. An outcome describes a desired end result for a session, along with a rubric that a grader uses to score the agent's work. This API has beta status, and it supports outcomes on all of its models, a list that includes `claude-fable-5-2`, `claude-opus-5-6`, `claude-sonnet-5-6` and `claude-haiku-4-5-20251001`. An outcome starts when the developer sends a `user.define_outcome` event to a Managed Agents session.